**Q: We terminate TLS at a load balancer before traffic reaches the app that receives MCP event webhooks. Does that break signature verification?**

It doesn't. SEP-3415 (the MCP Events extension, created 2026-10-05) says intermediaries MAY terminate TLS on webhook deliveries. The HMAC signature covers the raw body and the timestamp, so nothing in the verification path depends on end-to-end TLS.

The callback URL itself is a separate matter. `https` is mandatory for `delivery.url`, the address you register with `events/subscribe`, and a server rejects a non-`https` value with `InvalidParams`. So the public URL uses `https://`, your load balancer may end the TLS connection, and your application computes the HMAC over the raw body bytes, never over re-serialized JSON.